A travel agency's chat assistant goes silent whenever it looks up hotel availability. A customer types "actually, make it three nights" and gets nothing back until the slow lookup returns. The assistant runs on Claude Managed Agents, where an agent works inside a session and calls tools.

That silence is how a session behaves without async tools: the agent does nothing else until its tool calls have results. With async tools, the agent can keep working and answer your messages while calls run, so it can respond to the customer's change of plan during the lookup.

A Claude Managed Agents session has async tools only if it was created with them. The agency therefore has to ask for them when it starts each new session, on a model that supports them, and its client has to be updated to answer calls the async way.